**Who holds copyright in the math check instructions**

Apache-2.0 is the license covering the instructions Claude follows to build a 1–3 item formative check for a math standard, stated with the identifier `SPDX-License-Identifier: Apache-2.0`. Two organizations have copyright notices on those instructions, each for the year 2026: Learning Commons and Anthropic, PBC. The file in question is `references/math.md`, part of the `k12-check-for-understanding` skill that Anthropic publishes in its `k12-teacher-skills` repository on GitHub.